**Claude Desktop: naming what is off limits**

A file-organizing task in Claude Desktop has Claude sort the files on a desktop or in a folder that the user has granted access to. Part of the required context at the start is a mention of anything Claude shouldn't touch. The folder for a project the user is in the middle of is a typical example. The user states these exclusions when getting started, along with creating the new task and granting desktop or folder access.